On Claude Platform, the session tool runner is what Anthropic's SDK tool runner becomes when it is paired with Managed Agents. It waits on a session's custom tool calls, meaning calls to tools that the developer supplies, and runs the developer's tools for them. The agent loop is run by the session itself. The Python, TypeScript and Go SDKs include this helper. Managed Agents support for the tool runner is in beta, for all models, on the Claude API and Claude Platform on AWS.